A small-firm attorney who has never written a line of code keeps noticing a slow, paperwork-heavy process that software might help with. She wonders whether someone without programming experience has ever built a working AI tool and gotten it used by real institutions.

One example appears in a Code with Claude session description on claude.com. It says that a personal injury lawyer with zero coding background won the Claude Code Global hackathon. According to the same description, the lawyer then took CrossBeam, an AI permit review system, to production city pilots.

The example matches her question on both points. The builder came from law rather than software, and the project did not stop at the competition. As the Code with Claude description tells it, the hackathon win came first, and CrossBeam's move into production pilots with cities followed.